**How do I wire a "Stop job" button to a running Claude batch? Backend is TypeScript.**

Have the button's handler call `cancel` on the Message Batches API with the batch's `id`, which you got when the batch was created. The call returns the batch with `processing_status` set to `"canceling"`, a value that your UI can display. With `client` as an `Anthropic` client from `@anthropic-ai/sdk` and `messageBatch` as the created batch:

```typescript
const cancelled = await client.messages.batches.cancel(messageBatch.id);
console.log(`Status: ${cancelled.processing_status}`); // "canceling"
```

Update the code that reads results as well. A canceled request shows up with `result.result.type` equal to `"canceled"`, so give your switch a `"canceled"` case alongside `"succeeded"`, `"errored"` and `"expired"`.